A developer at a freight brokerage wants Claude to log in to carrier portals that offer no API, read quoted rates off the screen, and fill in booking forms. Her first attempt, a hand-written scraper, breaks whenever a portal changes its layout.

Claude Platform's browser and computer use SDK toolsets fit this job. They are classes in the Python and TypeScript SDKs that connect Claude to a web browser or a desktop. She supplies the driver, the code that operates the browser, and the SDK passes each call from Claude to it.

Two conditions shape her plan. The toolsets are in beta and work only on select models, so she checks her model against her platform's list. On every supporting platform, the way in is the Messages API. In Python, she passes the toolset instance in `tools` to `client.beta.messages.tool_runner`, which runs the agentic loop.